A student who is new to Claude Code in the terminal realizes that some of the notices at launch are hidden. He is curious whether one of them concerns his setup, and he has been quitting and relaunching in the hope of catching more text on the screen.

A keyboard shortcut does the job. Claude Code 2.1.326, released November 16, 2026, added Ctrl+O to show hidden startup notices, the messages that Claude Code has at launch but does not display in full view.

He starts Claude Code, presses Ctrl+O, and reads the notices that were hidden. No relaunch is needed. If his installation came from an older download, `claude --version` prints the installed version, and the shortcut for startup notices arrived with 2.1.326.